**Does a Security posture event say which organization it belongs to? A real-looking payload would help.**

Yes, in two forms: an `organization_id` starting with `org_` and an `organization_uuid`. Here is one element of the `data` array from the Compliance API Activity Feed:

```json
{
  "id": "activity_01Hq7ZtYc4Vb2NmKx8RsPd3W",
  "type": "org_security_control_attestation_updated",
  "created_at": "2026-10-20T15:04:00.220114Z",
  "organization_id": "org_01JuY4bkwkH1x4PodBJaWmh2",
  "organization_uuid": "91012d09-e48b-438e-a489-1bebfd8fa6f9",
  "actor": {
    "type": "user_actor",
    "email_address": "priya@example.com",
    "user_id": "user_01WxYzAbCdEfGhJkMnPqRsTu",
    "ip_address": "192.0.2.34",
    "user_agent": "Mozilla/5.0..."
  },
  "control": "directory_sync_enabled",
  "action": "attested",
  "status": "accepted_risk"
}
```

The `id` begins with `activity_`, and `created_at` is a UTC timestamp. The nested `actor` object describes who acted. The remaining three fields describe the change itself: in this sample, the `directory_sync_enabled` control was attested with the status `accepted_risk`.